An admin hoping to give a whole team one shared pot of money in Claude Enterprise will not get that by setting a limit on the team's group. Every person who inherits the group's figure is gated on their personal spend alone, so the figure works as a per-member default and not as a combined total. In the Spend Limits API this arrangement is the group spend limit, and a member covered by it shows `rbac_group` in the `source` field of their effective limit row.